Usage and Cost reporting in the Claude Console is visible to three user roles: Developer, Billing, and Admin. A person who holds any one of them can open the Usage page at platform.claude.com/usage to review API usage and the Cost page at platform.claude.com/cost to review spending. The same three roles apply to both reports.